Device Identification and Regulatory Status is the first part of the device version of subsection 6.1 in the clinical-trial-protocol skill (Anthropic's anthropics/healthcare repository). It gives the device name, the manufacturer's name and location, the FDA classification (Class I/II/III with product code), and the regulatory status. A 510(k)-cleared device lists its K-number and clearance date. A De Novo device lists its DEN-number and classification date. A device with premarket approval (PMA) lists its P-number and approval date. An investigational device lists the status of its Investigational Device Exemption (IDE) application and the IDE number, if applicable.